**Q: I spent a long time on my agent's system prompt. When it spins up helpers inside a workflow, they inherit that prompt, don't they? Same model too?**

They get the same model but a different prompt. In Claude Managed Agents (beta), a workflow is a program that an agent writes to run many agents, and an agent defined by the workflow is called an inline agent. It uses the model of the session agent, which is the agent the session runs. Its system prompt is the one the workflow wrote, so don't count on the session agent's prompt being in force on that thread.

The inline agent's name and description also come from the workflow. When the workflow supplies no name, the server assigns one.